**Get Skill on Claude Platform on AWS**

Get Skill on Claude Platform on AWS retrieves one skill by ID through a request signed with AWS SigV4. The host includes the AWS region, curl's `--aws-sigv4` option performs the signing, and `--user` passes the access key ID and secret access key. Headers carry the session token, the workspace ID and the version.

```bash
curl https://aws-external-anthropic.$AWS_REGION.api.aws/v1/skills/$SKILL_ID \
    -H 'anthropic-version: 2026-10-21' \
    --aws-sigv4 "aws:amz:$AWS_REGION:aws-external-anthropic" \
    --user "$AWS_ACCESS_KEY_ID:$AWS_SECRET_ACCESS_KEY" \
    -H "x-amz-security-token: $AWS_SESSION_TOKEN" \
    -H "anthropic-workspace-id: $ANTHROPIC_AWS_WORKSPACE_ID"
```